During testing of a gardening advice app, the second attempt after a Claude refusal sometimes ends in an HTTP 400 with no text at all. The developer had assumed that a bad discount token would be ignored and the call billed at full price.

That assumption is wrong for fallback credit, the beta Messages API feature (header `fallback-credit-2026-07-01`) in which a refusal returns a token that makes a retry on another model cheaper. When the retry passes `fallback_credit_token` as a plain string and the token fails, the default result is a 400 error and no answer.

The app has two ways forward. It can catch the 400 and recover in its own code, bearing in mind that a retry without a token can run and bill server tools again. Or it can replace the string with `{"token": token, "mode": "best_effort"}`, which returns the answer at the normal price.